Either an encryption key or a secret manager has to be in place before a self-hosted Claude Managed Agents server will keep OAuth tokens for a Model Context Protocol (MCP) server. One of the two is sufficient for this storage requirement, and a server that has neither turns the credential away. The encryption key is already set for you by the Kubernetes install and by the Docker Compose install. The tokens themselves go into a vault, in a credential whose type is `mcp_oauth`.